Smart reports on Claude Enterprise plans treat some sessions differently from the rest. When Claude identifies a session as involving a restricted topic, a category that includes personal conversations, that session is used only for aggregate analysis and has no summary. Personal conversations get a further limit: the report includes neither their individual sessions nor names.